# Worked Example: Skipping Discovery with a Complete Opening Message

A developer has the `mcp-server-dev` agent skills installed and wants a Model Context Protocol (MCP) server for a cloud ticketing API. A build starts with a request to the coding agent for help building an MCP server. The entry skill, `build-mcp-server`, triggers on plain language, and it can also be called directly through the agent's skill-invocation syntax.

A short request such as "Help me build an MCP server" leads to a brief discovery phase, which runs before any code is written. This developer instead answers the five discovery topics up front:

> Help me build an MCP server. It connects to our cloud ticketing API. My team will use it. It needs a handful of operations. Plain text results are enough. The API uses OAuth 2.0.

| Discovery topic | Possible answers | Given here |
| - | - | - |
| What it connects to | Cloud API, local process, filesystem, hardware | Cloud API |
| Who will use it | Just you, your team, anyone who installs it | Team |
| Action surface size | A handful of operations, or wrapping a large API | A handful |
| User interaction | Plain text, structured input via elicitation, rich UI widgets | Plain text |
| Upstream auth | API keys, OAuth 2.0, none | OAuth 2.0 |

Because the message covers every topic, the agent skips ahead to the recommendation. The default for anything wrapping a cloud API is remote Streamable HTTP. One deployment serves the whole team with zero install friction, and the server can handle the redirects and token storage that let OAuth flows work properly.

For this path, the reference skill includes scaffolds for Cloudflare Workers and for portable Express/FastMCP setups.